Three situations determine which AWS region to pass when you apply the Terraform setup for a customer-held Enterprise Frontier Safeguards (EFS) bucket. Reapplying calls for the region of the earlier apply. Applying for the first time calls for the region shown in the Claude Console's command. Having no such command calls for Anthropic's recommendation, `us-east-1`. Whichever applies, the value goes in two places: the `AWS_REGION` environment variable and the Terraform variable `region`, for example `AWS_REGION=us-east-1` together with `-var "region=us-east-1"`. A mismatch halts the run before it changes anything.